A consultancy delivers the same invoice-sorting agent to clients on four stacks. The engineer writing the starter templates knows the JSON that lets the server judge each tool call, `{"type": "auto"}`, but needs the typed spelling for each language.

In Claude Managed Agents this is the `auto` permission policy. Java, PHP and C# call the class `BetaManagedAgentsAutoPolicy`.

Java 2.63.0+:

```java
.permissionPolicy(BetaManagedAgentsAutoPolicy.builder().build())
```

PHP 0.48.0+:

```php
permissionPolicy: BetaManagedAgentsAutoPolicy::with()
```

C# 12.48.0+:

```csharp
PermissionPolicy = new BetaManagedAgentsAutoPolicy()
```

Go 1.72.0+ differs in two ways: the type name ends in `Param`, and it is set as the `OfAuto` arm of the `PermissionPolicy` union.

```go
OfAuto: &anthropic.BetaManagedAgentsAutoPolicyParam{}
```

A client on an older release upgrades or builds the request with cURL or `ant`. Each template still needs approval handling, since `auto` can pause a call until a `user.tool_confirmation` arrives.